**Limiting a usage report to certain claude.ai Projects**

To count only the tokens used inside particular claude.ai Projects, supply each Project's ID in full, since matching is exact. Such IDs look like `claude_proj_...` or `chan_...`. Anything that happened outside a Project is absent from the filtered result. The filter is `claude_project_ids[]`, offered by the Claude API's token usage endpoint, which is in beta:

```
GET /v1/organizations/analytics/usage?starting_at=2026-03-01T00:00:00Z&claude_project_ids[]=claude_proj_...
```